**Q: My script is only a few lines long. Can't I just paste my Claude API key in as a string at the top of the file and move on?**

Don't do that, even for a short script. Keys hardcoded in source files are how they end up leaked on GitHub: the file gets committed and pushed, and the key goes with it.

Store the Claude API key in an environment file, for example `.env.local`, so that it stays out of your version control. An environment file holds values like this separately from the code. In the Anthropic TypeScript SDK, the basic client setup has no key written in it:

```typescript
import Anthropic from "@anthropic-ai/sdk";

const client = new Anthropic();
```